# tfcompat Results: Questions and Answers

These answers concern `tfcompat`, which compares provider checkouts OLD and NEW in anthropics/terraform-provider-anthropic.

**What do the exit codes say?**
Code 0 requires two things: every settable path of OLD was tested, and NEW is no worse. Code 1 signals findings. Code 2 means the tool could not run.

**Why did an untested path give exit code 1?**
A path the tool could not test is itself a finding, of kind `uncovered`.

**How is a finding laid out?**
Its first line gives the kind, resource type, stage, and file. Terraform's message, or the values that differ, follows on indented lines.

**Why does a finding cover an entire workspace?**
When a failure is tied to no file or resource, `tfcompat` cannot locate it and reports one finding for the workspace.

**An attribute became sensitive. Why is a planned update reported?**
The tool cannot detect that an attribute became sensitive; the finding takes the form of a planned update instead.

**What can a clean result still hide?**
Among other gaps: how NEW plans a configuration that OLD validates but refuses to plan, such as one for an imported resource; a destroy that OLD refuses; and type changes on computed data source attributes or on resource attributes OLD holds only as null.

**How is a finding reproduced?**
Move to the stage's workspace under `-work/new/`, or to `<stage>-parts-new/` for a `parts/` file, and run `tfcompat serve NEW`. From a second shell in that directory, run the printed `export` line, then `terraform validate` or `terraform plan -refresh=false`. The `destroy` stage also takes `-destroy`.